**Claude for PowerPoint and existing decks and templates**

Claude for PowerPoint follows the look and conventions of the deck or template that a user adds to, according to Anthropic's changelog. It also starts from the user's templates. These are two related behaviors: one concerns adding to a deck or template that already exists, and the other concerns the starting point of the work. Anthropic listed both in the entry that announced parallel slide building.